Court papers from a debt collector arrived at Priya's home on a morning when her bakery was short-staffed. She is defending herself without an attorney, and two questions press on her: how long she has to respond, and what happens if she is late.

The Courtroom5 plugin for Claude includes a tool called `deadline_calculator` that is aimed at both questions. According to the Courtroom5 marketplace listing, it returns precise procedural deadlines, meaning the time limits set by court procedure, along with the consequences of missing them. The results are given by state and by court level, so the state and level of the court named on Priya's papers are what matter for her answer. The listing names defendants in debt collection lawsuits among the people Courtroom5 is built for, and says its tools cover all 50 US states.